Hoping that brand updates would flow out automatically, a platform engineer named Ravi pointed his company's configuration at a Git branch name. The brand styles never showed up for anyone, and `main.log` in the app's logs folder shows the plugin's name with the word `unpinned`.

Claude Desktop on third-party (3P) loads organization design systems (brand templates for designs and slides) from a plugin marketplace. For a Git marketplace, the fix for `unpinned` is to set `ref` to the full 40-character commit, not a branch or tag:

```json
{
  "allowedPluginMarketplaces": [
    {
      "source": "github",
      "repo": "acme/brands",
      "ref": "3f9c1a7be04d52816f0c9d3e8a7b64125de0f983",
      "credentialKind": "userGit"
    }
  ]
}
```

In the Enterprise Admin Console, the commit goes in the **Ref** field. Had Ravi's marketplace been a file on a web server, the same log word would mean setting `manifestSha256` in the marketplace's entry.